**Q: I moved to a new Mac with the Claude Desktop export. One project arrived with its files and another arrived without them. Why the difference?**

Check where each project's folder was. In Claude Desktop for Claude for Government, the export zip file includes your projects and their instructions, but it includes a project's files only if the project's folder is directly inside Claude Desktop's `Projects` folder. By default that's `Claude/Projects` in your home folder. A folder stored somewhere else doesn't have its files packed.

For projects that arrive, accept the instructions on the new computer, because Claude doesn't follow imported instructions until you do. To use a project's files in Chat, add the folder again and start a new chat.